**After moving to Claude Haiku 5.5, the bounding boxes we draw on large screenshots are off, yet nothing errors. Where should I look?**

Look at the image limits in your coordinate rescaling code. Code that rescales point or bounding-box coordinates has to use Claude Haiku 5.5's own long-edge and visual-token limits. With any other limits, the coordinates can come out wrong and no error tells you.

Claude Haiku 5.5 uses the high-resolution image tier, which downscales images above 2,576 pixels on the long edge or 4,784 visual tokens. Claude Haiku 4.5 and earlier Haiku models use the standard tier, with limits of 1,568 pixels or 1,568 visual tokens. If those older numbers are hardcoded, update them.